Argo CD and `kubectl apply` installs (Kustomize included) of an MCP tunnel in Claude Enterprise follow the Helm instructions where their tool has none, and the certificate authority (CA) fingerprint is such a case. On release 3.0.0 or later, read `ca.crt` from the `mcp-tunnel` secret in the `mcp-tunnel` namespace:

```bash
kubectl -n mcp-tunnel get secret mcp-tunnel -o jsonpath='{.data.ca\.crt}' | base64 -d |
  openssl x509 -noout -fingerprint -sha256 | cut -d= -f2 | tr -d : | tr A-F a-f
```

The exception is an install with your own server certificate, which fingerprints the `ca.crt` of the CA that signed its deployed `tls.crt`.